**Q: Objects are pouring into `slab/` already, so the new workspace is good to go, right? It shares a bucket with our older Enterprise Frontier Safeguards workspace on Claude Platform on AWS.**

Not yet. In Enterprise Frontier Safeguards (EFS, in beta), new objects under `slab/` or `safeguards-data/slab/` normally signal that a workspace's **Sealed Safety Data storage** selection has taken effect. That signal fails when another workspace is already sending data to the same bucket, because fresh objects there don't show that your latest change is live.

For a shared bucket, ask your Anthropic account team before real traffic goes to the new workspace. Until then, send it only test requests with no sensitive data, since Sealed Safety Data might go to Anthropic-managed storage before the selection takes effect.